**Coding standard: tool-call branches in Managed Agents workflow clients (Python SDK, beta)**

Our clients follow dynamic workflow runs, the many-piece jobs a Claude Managed Agents agent can start. They open the event stream before sending the task, track each run from `workflow_run.created` to `workflow_run.status_ended` (a `workflow_run.error` leaves the run open), and exit at an `end_turn` idle with no open run or when the session terminates. Other idles keep the loop waiting, so `budget_reached` and `retries_exhausted` get their own handling. Inside the loop's `match event.type:`, three rules govern tool calls.

1. **Answer allowed custom calls on arrival.** These have `evaluated_permission` equal to `allow`.
2. **Survive a refused answer.** The server can reject the result with a 400, for instance once it has archived the call's thread. Log it and continue.
3. **Never leave `ask` unhandled.** That value means the call paused for confirmation, under `always_ask` or under `auto` with no determination, and it waits until the client answers. Without an `ask` branch it waits indefinitely. Unattended clients deny. A branch approving everything is rejected in review, since it converts `always_ask` into always allow.

```python
case "agent.custom_tool_use" if event.evaluated_permission == "allow":
    result = call_tool(event.name, event.input)  # ours
    try:
        client.beta.sessions.events.send(
            session.id,
            events=[{
                "type": "user.custom_tool_result",
                "custom_tool_use_id": event.id,
                "content": [{"type": "text", "text": result}],
            }],
        )
    except anthropic.BadRequestError as error:
        print(f"Answer to {event.name} refused: {error.message}")
case ("agent.tool_use" | "agent.mcp_tool_use" | "agent.custom_tool_use") \
        if event.evaluated_permission == "ask":
    deny_call(event)  # ours: sends the denial
```

`call_tool` and `deny_call` are our own helpers, not SDK functions.